# Inbox triage in Claude for Outlook

Inbox triage is a feature of Claude for Outlook, an add-in generally available on Pro, Max, Team, and Enterprise plans (not Free) and through third-party platforms. Prompted with something like "What needs me?", Claude reads unread mail and attachments and splits them three ways. The first group holds action items for the user, each carrying a one-line reason. The second holds items Claude can handle, subject to the user's review. The third is noise, which can be archived in one selection. Triage works only in the user's own mailbox, not in shared or delegate mailboxes.